Sana from Workday, the Claude marketplace plugin for getting answers and taking action in Workday from Claude, is used under two agreements. The first is the customer's Workday Universal Main Subscription Agreement, abbreviated UMSA. The second is the End-User License Agreement, which the plugin's listing links at https://www.workday.com/en-us/legal/end-user-agreement.html. Use of the plugin is subject to both.